"If we try this for a month and tear it down, do we lose Claude's setup for all of Slack?" asks the lead developer of a university admissions portal, whose organization owner has already connected the workspace.

They don't lose it. In Anthropic's Terraform provider, the `anthropic_beta_claude_tag_slack_workspace` resource manages the Claude Tag settings of a Slack workspace that's already set up, such as one that an organization owner connected. Destroying that resource keeps the workspace and its settings.

The risk sits at the start of the trial. The workspace's first apply clears stored settings that `settings` leaves out, with no way to restore them, and this can turn Claude on or off. The team should write each setting worth keeping or import the workspace. The resource calls the Claude Tag API, a beta for Claude Enterprise organizations only.